VPC and firewall rules that you configure determine what a self-hosted sandbox for Claude Managed Agents (beta) can reach on the network. These egress controls are your responsibility. If outbound traffic is left unrestricted, a compromised tool execution is able to reach arbitrary external hosts. The recommended setup permits outbound connections solely to the endpoints your tools require. A sandbox whose tools need two hosts, for example, should have outbound access to those two and no others.